# Questions and answers: Claude Desktop changes of mid-September 2026

**I installed Claude Desktop from the Microsoft Store. How do I pass `--disable-gpu`?**
Command-line flags cannot be passed on Microsoft Store installs. Use the `chromiumFlags` setting in `claude_desktop_config.json`, which v2.110.0 (2026-09-15) added for GPU-related switches. The app applies them before graphics start up, so they can work around GPU driver crashes and rendering issues on launch.

**Why does the app no longer retry at once after a crash?**
Version 2.110.0 made crash recovery wait progressively longer between retries. After repeated crashes or failed starts, the error screen it introduced explains what happened and offers a Restart Claude button.

**Where did the calendar on the Routines page go?**
The same release removed it from Code. Cards became the only way that routines are shown.

**My SSH session used to hang after replies while my computer slept. Was that fixed?**
Yes. SSH and WSL Code sessions could stall for up to 10 minutes after each reply while the desktop app was closed or the computer was asleep, and v2.110.0 fixed that. It also stopped ending those sessions when they sit idle in the background.

**Do I need a new Claude Desktop version for Cowork to reach my files on Windows?**
No. On 2026-09-14 the issue was reported as resolved by a Microsoft update. Install the latest Windows update and restart. The fix is KB5129195 on Windows 11 24H2 and 25H2, KB5129242 on Windows 11 23H2, and KB5129236 on Windows 10 21H2 and 22H2.